An astronomy club's helper stacks a night's telescope exposures into one picture, a job of several minutes. The volunteer who maintains it wants members to keep talking to Claude Sonnet 5 meanwhile, and asks in what order the messages should go.

Async tools on the Claude Messages API follow this sequence:

1. Claude Sonnet 5 calls the stacking tool with a `tool_use` block.
2. The app starts the work and immediately sends a `tool_result` block with `status: "running"`.
3. The conversation continues. Claude Sonnet 5 can make other calls and reply to the member, and then it waits or ends its turn.
4. When stacking finishes, the app sends a second `tool_result` block for the same call, carrying the outcome.
5. Claude Sonnet 5 answers.

The app does the waiting between steps 2 and 4, since the API keeps no connection open during a wait.